**Q: We want each log line from a streamed Claude API call tagged with the message's identifier, starting from the first token. We read the SSE ourselves. How early can we get it?**

You can have it before any text arrives. The first Server-Sent Event in the stream is `message_start`, which fires once at the beginning and carries message metadata in a `message` object:

```
event: message_start
data: {"type":"message_start","message":{"id":"msg_...","type":"message",...}}
```

The identifier is `message.id`, a string that begins with `msg_`. Mind the two `type` fields: the outer one names the event (`message_start`), and the one inside `message` is `"message"`. Capture the ID in this handler and reuse it for the content block events that follow.